An engineer is building a market-research service in Go. A teammate asked her to turn on asynchronous tool support for its runs, and she has been scrolling through the agent's definition, among the model and tool settings, looking for the switch.

In Claude Managed Agents (under `client.Beta` in the Go SDK), the async tools setting is enabled when the session is created. A session is started from an existing agent and an environment with `client.Beta.Sessions.New`. Its parameters, `anthropic.BetaSessionNewParams`, include `AsyncTools`, a union of type `anthropic.BetaManagedAgentsSessionAsyncToolsParamsUnion`. Choosing the `OfEnabled` variant turns the setting on:

```go
session, err := client.Beta.Sessions.New(ctx, anthropic.BetaSessionNewParams{
    Agent: anthropic.BetaSessionNewParamsAgentUnion{
        OfString: anthropic.String(agent.ID),
    },
    EnvironmentID: environment.ID,
    AsyncTools: anthropic.BetaManagedAgentsSessionAsyncToolsParamsUnion{
        OfEnabled: &anthropic.BetaManagedAgentsSessionAsyncToolsEnabledParams{},
    },
})
if err != nil {
    panic(err)
}
```

`OfEnabled` points to an empty `anthropic.BetaManagedAgentsSessionAsyncToolsEnabledParams` struct. She adds this to the code that starts sessions with her stored agent ID.